Group chat orchestration is a collaborative multi-agent pattern described in Anthropic's "Building Effective AI Agents" guide. Several AI agents take part in one shared conversation thread and collaborate there through discussion. The guide gives three uses for that discussion: solving problems, making decisions and validating work. It lists the pattern among the variations of collaborative systems, where agents interact as peers, alongside event-driven coordination and blackboard architectures.